**Claude Code dynamic workflows in Enterprise custom roles**

Claude Code dynamic workflows let Claude run large engineering tasks, such as migrations, audits, and codebase-wide bug hunts, from start to finish in a single session. They are on by default for the whole Claude Enterprise organization. A single run can last for hours and use more tokens than a typical session, so admins should decide which roles have access. For members on custom roles the capability is additive like any other: a role must grant it before they can use it. To restrict a specific group, leave the capability off in that group's role.